When a push to your GitHub pull request didn't start a review because Claude's managed Code Review service kept the earlier result, you can still ask for a fresh one. There are two ways to do it: post `@claude review` as a top-level comment on the pull request, or open the **Claude Code Review** check run and click **Re-run**.